For years, a crossword-clue generator has carried a home-made adapter. Some of its Claude calls use `.with_raw_response` and others use `.with_streaming_response`, and on 0.x of the `anthropic` Python SDK the two accessors returned different classes that the adapter smoothed over.

Version 1.x brings them together. In 0.x, `.with_raw_response` gave back `LegacyAPIResponse` on the sync and async clients alike. It now returns `APIResponse` on a sync client and `AsyncAPIResponse` on an async one, the very classes that `.with_streaming_response` was already using. The streaming code therefore stays exactly as it is. The raw-response side does break and needs edits: `.text` becomes `.text()`, `.content` becomes `.read()`, and on async clients the body methods `parse()`, `json()`, `text()` and `read()` are awaited.